**Decision guide: delete or archive a beta organization resource in the Anthropic Python SDK**

The resources under `client.beta.organization` do not share one removal method. Some have `delete`, which sends an HTTP DELETE request, and some have `archive`, which sends a POST to a path ending in `/archive`. Choose by resource type.

*For an external key, call `delete`.* `client.beta.organization.external_keys.delete(external_key_id)` sends DELETE /v1/organizations/external_keys/{external_key_id} and answers with `ExternalKeyDeleteResponse`. The resource's `validate(external_key_id)` method is a separate POST to /v1/organizations/external_keys/{external_key_id}/validate, and it returns `ExternalKeyValidateResponse`.

*For an organization invite, call `delete`.* `client.beta.organization.invites.delete(invite_id)` sends DELETE /v1/organizations/invites/{invite_id} and returns `InviteDeleteResponse`. Invites also offer `create`, `retrieve` and `list`, but no `update`.

*For a federation issuer or a federation rule, call `archive`.* Neither resource has `delete`. `client.beta.organization.federation.issuers.archive(federation_issuer_id)` posts to /v1/organizations/federation_issuers/{federation_issuer_id}/archive, and `client.beta.organization.federation.rules.archive(federation_rule_id)` posts to /v1/organizations/federation_rules/{federation_rule_id}/archive.

*For a service account, call `archive`.* `client.beta.organization.service_accounts.archive(service_account_id)` posts to /v1/organizations/service_accounts/{service_account_id}/archive and returns a `BetaServiceAccount`. A `delete` method does not exist on this resource.

*For an API key, neither method is available.* `client.beta.organization.api_keys` has exactly three methods: `retrieve(api_key_id)`, `update(api_key_id, **params)` and `list(**params)`. It cannot create keys either. The one write operation is `update`, a POST to /v1/organizations/api_keys/{api_key_id} that returns a `BetaAPIKey`.